A Go developer working on a fleet-monitoring backend likes to build his tools from source. He installs Anthropic's command-line tool to try Claude Managed Agents (beta), then types `ant`, and his shell cannot find it.

The `ant` CLI can be installed from source with `go install`, which requires Go 1.26.11 or later:

```bash
go install github.com/anthropics/anthropic-cli/v2/cmd/ant@latest
```

This command places the binary in `$(go env GOPATH)/bin`. If that directory is missing from `PATH`, the shell has nowhere to find `ant`, which matches his symptom. He adds the directory like this:

```bash
export PATH="$PATH:$(go env GOPATH)/bin"
```

He should confirm both conditions, a Go version of at least 1.26.11 and that directory on `PATH`, and then run `ant auth login` to sign in.